Model support for thinking titles starts with Claude 4 and covers later models, among them `claude-opus-5-6`, `claude-sonnet-5-6` and `claude-haiku-5-5`. The titles, brief streamed lines that describe what Claude is working on, function with adaptive thinking and with extended thinking. They are a Messages API beta that needs a streamed request and the `thinking-display-titles-2026-12-01` header. On Amazon Bedrock's `bedrock-runtime` endpoint, Claude 4.6 and earlier models might answer that header with a 400 error.